**New to SEO here. My audit from the marketing plugin mentions "SERP feature ownership". Does that just mean who ranks first on the results page?**

No. In the `/seo-audit` skill of Anthropic's marketing plugin, SERP feature ownership refers to which competitor appears in special features of the search engine results page (SERP). The skill names four such features: featured snippets, People Also Ask, image packs and knowledge panels. Ranking position is handled elsewhere in the same competitor comparison step, under keyword overlap, which looks at the keywords both sites rank for and where each site ranks higher.